An API version, a list of beta values, and a workspace ID can each accompany a request that updates a resource in a Claude API Managed Agents session (beta). The version and the workspace ID are strings, while the betas form an array of AnthropicBeta. On Update Session Resource these optional headers are `anthropic-version`, `anthropic-workspace-id` and `anthropic-beta`.